**Q: Video transcoding tool, takes ages. Any way to acknowledge Claude's call now and deliver the output afterwards?**

Async tools cover this case. They are an optional Claude API feature for slow custom tools. Normally, the user message that follows Claude's `tool_use` blocks (its tool requests) carries the output of each call in a `tool_result` block. With async tools, the `tool_result` block for the slow call can have `status: "running"`, and you send the tool's output in later messages. The transcoding call still gets its `tool_result` in that next user message, matched by `tool_use_id` and sent alongside the results of any other calls from the same turn. Only the output is deferred.